A team whose OAuth app lets customers pay for Claude API usage through their own Claude organization doesn't have to design the linking button from scratch. Markup and styling are already specified for it: Anthropic gives the HTML, the CSS, the colors, and the logo. The feature behind this arrangement is Linked billing, currently in beta on Claude Platform, under which a customer approves the app on Anthropic's pages and the customer's organization pays for the usage at its own rates. The button is called "Link your Claude organization".